# Code review: a rollout script for Claude Code on Google Cloud's Agent Platform

A pull request adds a script that starts Claude Code against Claude Models on Google Cloud (Google managed) without the login wizard:

```bash
CLAUDE_CODE_USE_VERTEX=1
CLOUD_ML_REGION=global
ANTHROPIC_VERTEX_PROJECT_ID=YOUR-PROJECT-ID
claude
```

**Comment 1: export the variables.** The three names are the right ones for CI or a scripted rollout, but they have to reach the `claude` process. Export them in the shell where it starts:

```bash
export CLAUDE_CODE_USE_VERTEX=1
export CLOUD_ML_REGION=global
export ANTHROPIC_VERTEX_PROJECT_ID=YOUR-PROJECT-ID
claude
```

Replace `YOUR-PROJECT-ID` with the real Google Cloud project ID.

**Comment 2: add a verification step to the README.** Ask people to run `/status` inside Claude Code. A missing API provider line means that the variables aren't getting through to the process. When the setup works, that line shows Google Vertex AI, and three more lines report the details: GCP project gives the project ID, Default region gives the region, and Model gives the resolved model.

**Comment 3: mention credentials.** The variables select the service, project and region, but they don't sign anyone in. A developer who sees "Could not load the default credentials" needs to run `gcloud auth application-default login`, which sets up Application Default Credentials, the Google Cloud credentials that Claude Code uses.

**Comment 4: flag the cost.** This script pins no primary model. In that state Claude Code's primary model is `claude-opus-5-5`, and usage is billed at the Opus rate. Claude Opus models cost more per token than Claude Sonnet models, so the team should decide whether to pin a model before merging.